An IT administrator, Darnell, is setting up two Slack channels. The engineering channel wants Claude to look things up in Confluence runbooks. The office events channel only wants reminders of what people agreed in earlier messages. He wonders whether both need the same setup.

They do not. Claude Tag, which replies to `@Claude` messages in Slack, needs a "Knowledge and docs" connection on a channel to search the tools where documents live. Google Drive, Notion and Confluence are examples of that connection type. Engineering therefore needs Confluence connected, and Darnell, as an admin, can add it if it is missing. The events channel needs no connection, because answers drawn only from channel history require none. To see what either channel has, he posts `@Claude what can you access from this channel?` there.